**Q: Minimal example of a plugin command that wraps one MCP tool?**

The Simple Tool Wrapper pattern in the plugin-dev mcp-integration skill for Claude Code does this. A command file pre-allows a single MCP (Model Context Protocol) tool through `allowed-tools` in its frontmatter, then lists steps around the call:

```markdown
# Command: create-item.md
---
allowed-tools: ["mcp__plugin_name_server__create_item"]
---

Steps:
1. Gather item details from user
2. Use mcp__plugin_name_server__create_item
3. Confirm creation
```

The command first collects details from the user, then calls the pre-allowed tool, then confirms the result. The skill recommends this pattern when you want validation or preprocessing to happen before the MCP call.